**Worked example: narrowing a PD-L1 binder panel with Binder Gauntlet**

The guide to Binder Gauntlet, Anthropic's Claude Code skill for de novo miniprotein binder design, tells first-time users to bring nothing of their own and to work on a public sample. The target is the IgV domain of human PD-L1, UniProt Q9NZQ7, residues 18–132. The sample contains a small public reference panel and four Protein Data Bank entries: the domain alone, and its complexes with PD-1, with an engineered high-affinity PD-1 and with a therapeutic antibody fragment.

Once a binding site is chosen and the reference panel has been screened, the guide's design brief asks Claude to narrow the field in stages.

1. **Generate.** At least two different backbone generators produce backbones against the site, and sequences are designed onto them. The aim is a few hundred candidates of 50–120 residues.
2. **Refold.** Two structure predictors refold every candidate in complex with PD-L1. Suppose that both are confident about a candidate's interface but the refolded pose disagrees with the design model. That candidate is not kept, because confidence from both predictors and pose agreement are required together.
3. **Check at each round.** The skill's cheap checks run on the current shortlist at every selection round, not just at the end, and they should change what is kept, dropped or redesigned. A running list records what was set aside and why.
4. **Cluster and pick.** Survivors are grouped by backbone shape, and about thirty are picked to cover as many clusters as the scores allow. No sequence may be a close copy of the target or of anything in the supplied structures or controls.

The guide describes PD-L1 as well-studied, rigid and single-domain, with a known functional face. That makes it a fair setup test and an easy case, and other targets will probably be harder.